**How do I change the title of an old session from code? I'm using `@anthropic-ai/claude-agent-sdk`.**

Call `renameSession()` from the TypeScript Agent SDK. It takes the session's UUID and the new title:

```typescript
function renameSession(
  sessionId: string,
  title: string,
  options?: SessionMutationOptions
): Promise<void>;
```

The rename works by appending a custom-title entry to the session, and the promise resolves with no value. There is one rule for `title`: something has to be left after whitespace is trimmed, so `""` and `"   "` are not valid titles.

```typescript
import { listSessions, renameSession } from "@anthropic-ai/claude-agent-sdk";

const [latest] = await listSessions({ dir: "/path/to/project", limit: 1 });

if (latest) {
  await renameSession(latest.sessionId, "Checkout refactor");
}
```

Here `listSessions()` supplies the UUID of the project's newest session.